# How to handle a refused workspace save with an EFS bucket

These steps are for Enterprise Frontier Safeguards (EFS, in beta) with customer-owned storage on Amazon S3, where a bucket in your AWS account holds a workspace's Sealed Safety Data. They apply when the bucket passed **Test setup** in the Claude Console and the workspace save then failed.

1. **Read the failed checks.** Anthropic repeats the **Test setup** checks the first time you select the bucket for a workspace and save, and the Claude Console lists any failures in a dialog.
2. **Look for changes since the test passed.** The candidates are a bucket setting, the bucket's KMS key, an IAM role, and an AWS organization policy. The other possible reason is that another Anthropic organization has used part of this setup or, if your roles have fixed names such as `anthropic-efs-ingest`, this AWS account.
3. **Check whether the error is about Human Review.** It may say that Enterprise Frontier Safeguards needs Anthropic Human Review off, or that Anthropic doesn't offer Human Review of data in your own storage. With either message, the save changed nothing. Two conditions have to hold: Anthropic has approved your organization to turn off Anthropic Human Review, and your organization's policy doesn't require it.
4. **Obtain the approval if it is missing.** An Organization Admin accepts the terms. If the terms aren't offered, ask your Anthropic account team.
5. **Get the policy changed if it requires Anthropic Human Review.** Ask an admin to do this. While that policy is in force, the **Enterprise Frontier Safeguards** card might show **Ineligible**.
6. **Retry if neither cause applies.** Reload the page and save again. Contact your Anthropic account team if the Human Review error returns.